Eight is the most pools of persistent text documents that a single Claude Managed Agents session can have attached. The reason to use more than one is a difference in ownership or lifecycle. Shared reference content can be attached `"read_only"` while one user's notes are attached `"read_write"`, or a shared agent config can be paired with a separate store for each end-user, team or project. Each pool is a memory store (public beta), listed as its own `memory_store` entry in `resources[]` at session creation.